The `keep` value of `clear_thinking`, a context editing option in the Claude API, affects how well the beta advisor tool's advisor-side cache works. Any value other than `"all"` shifts the transcript quoted to the advisor model on each turn, and the result is advisor-side cache misses. The damage is limited to cost; the quality of the advice does not change. Use `keep: "all"` to hold the advisor's cache stable.